**Asking Google for the right permission from Claude Tag**

A finance systems analyst wants Claude to read budget spreadsheets in Drive. He is filling in the **Custom connector** form in Claude Tag with a GCP service-account key, sees a field marked optional, and is about to skip it.

That field is **Scopes**, which holds the Google API scopes that the connector requests. For his goal, he enters:

```text
https://www.googleapis.com/auth/drive.readonly
```

An empty field doesn't mean that no scope is requested. The connector then asks for this default:

```text
https://www.googleapis.com/auth/cloud-platform
```

For Google Workspace data such as Drive, whichever scopes the connector requests must also be listed in the service account's domain-wide delegation entry in the Google Admin console. The field belongs to the service-account route only; the Google sign-in form has no scopes to choose.